**Which tools in Claude's Mixpanel connector handle projects, events and properties? I'd like the exact names.**

Seven of the Mixpanel connector's 20 tools fall into that group. For projects there is a single tool, Get-Projects. Events have three: Get-Events, Get-Event-Details and Edit-Event. Properties also have three: Get-Property-Names, Get-Property-Values and Edit-Property. Five of the seven are named with "Get" and two with "Edit", one edit tool each for events and properties. Property names and property values are split into separate tools. These names appear as written in the connector's listing in the Claude marketplace on claude.com.